Last year, Gareth's consulting firm asked Anthropic's Support team to bill its self-serve Claude Team plan to an address other than the one on the company card, and Support verified the request. Now that card is expiring. The replacement is registered at yet another address, and Gareth fears that adding it will undo the arrangement.

It won't. On Pro, Max and self-serve Team plans, the billing address is normally set automatically to match the payment method. Once Support has verified a billing address that differs from the payment method address, however, that billing address no longer updates automatically when the customer changes payment methods.

Gareth can go to Settings > Billing and click "Update" to the right of the current payment method. It also follows that if the firm relocates, swapping cards alone won't move the verified address, which determines how its taxes are calculated.